A theater's box office manager volunteers to test the new link between claude.ai and the ticketing system, and asks the engineer what to do. The ticketing MCP server runs behind a Claude Enterprise MCP tunnel, an Owner has added its custom connector, and the test calls for a member of the organization.

The manager's part has three steps. She finds the connector in her connector settings in claude.ai, clicks **Connect** to sign in, and asks Claude to use one of the connector's tools, such as looking up seats for Friday. That tool call is what proves the tunnel's domain and certificate are correct. The engineer should be ready at a terminal, because the `mcp-proxy` log is searched for `request completed` within 2 minutes of the call, and status `200` or `202` means the tunnel works.